**Q: What goes in the handoff note I pin for Claude before time off?**

For the pinned message in your own Claude Tag channel (the Slack channel you share with Claude), cover four points:

- **Coverage:** who is standing in for you, for example "Marta is covering."
- **Status:** where each piece of work stands, such as a billing migration waiting on legal or a dashboard rebuild paused until a design review closes.
- **Pointers:** what people should be directed to, like an onboarding runbook pinned in the channel.
- **Holds:** what stays put until you return, as in "Leave the pricing config alone until I'm back."

Keep it all in one message and pin it. Then tell Claude to answer from it and to pause the channel's scheduled posts.